`scripts/check.py` in Anthropic's commerce-agents repository compares the derived parts of the shopping agent's Managed Agents setup with the code they come from. `system.md` is derived from `shopping_agent.prompt`, and the custom tools in `agent.yaml` are derived from `shopping_agent.tools.registry`; the script checks both, along with the tool lists in the `shopping-agent/managed-agents` README. The manifest references `../../skills/`, so edits to a skill reach the next deploy. The MCP server reads its tool descriptions from the registry at startup.